**I assumed the Cowork network allowlist would block our EDR sensor from phoning home. Does it?**

It doesn't confine the sensor. An endpoint detection and response (EDR) sensor installed in the Claude Cowork virtual machine (VM) on a user's computer is able to send telemetry and data out of the VM, outside the Cowork network allowlist. The sensor connects to your vendor's cloud and reports VM activity just as it reports from the rest of the computer. This applies to the EDR integration in Claude Desktop, which is in beta for Team and Enterprise plans.